**We use the Claude Python client in a pretty unusual way, honestly nothing like the examples. Does that make minor upgrades riskier for us than for everyone else?**

It can. The Anthropic Python SDK generally follows SemVer (semantic versioning), yet it may release a backward-incompatible change as a minor version when that change isn't expected to impact the vast majority of users in practice. The test is about expected impact across users as a whole, so a team with an uncommon usage pattern could be among the few affected. For your setup, running your own tests before adopting a minor release of `anthropic` is reasonable. This is one of three exceptions; the others are changes that affect only static types without breaking runtime behavior, and changes to technically public internals not intended or documented for external use.